After generating an Amazon Bedrock API key (a bearer token), the way you send it to Claude in Amazon Bedrock depends on how you make calls. Direct HTTP requests carry it in a header. With Anthropic's client SDK, you place the token in the environment, in a variable named `AWS_BEARER_TOKEN_BEDROCK`:

```bash
export AWS_BEARER_TOKEN_BEDROCK="<your Amazon Bedrock API key>"
```